The inner loop, as taught in the Claude Academy course "AI Fluency for creative work", pairs two of the four AI Fluency competencies: Description and Discernment. Creators use it to examine their own practice by articulating what they do, how they do it, and how they work. That articulation is then turned into explicit standards against which work can be evaluated.